**Lab exercise: follow one session from the terminal with curl**

This exercise uses plain HTTP against Claude Managed Agents (beta). `$BASE_URL` holds the API address, `$API_KEY` the key, and `$SESSION_ID` the session to watch.

**Setup.** Order matters here. Call CreateAgent (`POST /v1/agents`) first to save an agent configuration, and then call CreateSession (`POST /v1/sessions`), since a session cannot start until its agent exists. Give the session work with SendEvents, a `POST` to `/v1/sessions/{session_id}/events` that delivers a user message. Tool results travel the same way.

**Part A: poll.** Switch the verb to `GET` on that path and it becomes ListEvents, which returns events in pages.

```bash
curl "$BASE_URL/v1/sessions/$SESSION_ID/events" \
  -H "x-api-key: $API_KEY" \
  -H "anthropic-version: 2026-10-21" \
  -H "anthropic-beta: managed-agents-2026-04-01"
```

**Part B: stream.** The second way to read a session is StreamEvents, which opens a server-sent events (SSE) connection at `/v1/sessions/{session_id}/events/stream`. The request below also opts in to live previews.

```bash
curl -g -N "$BASE_URL/v1/sessions/$SESSION_ID/events/stream?event_deltas[]=agent.message" \
  -H "x-api-key: $API_KEY" \
  -H "anthropic-version: 2026-10-21" \
  -H "anthropic-beta: managed-agents-2026-04-01"
```

The `-g` flag stops curl from interpreting the brackets, and `-N` turns off its output buffering.

**What to compare.** Run Part B once more without the query string. `event_deltas[]` is optional, and it is the switch that requests the live-preview `event_start` and `event_delta` events. Its other accepted value is `agent.thinking`, which can be tried in a third run.